**Q: My brother and I are splitting the cost of a gift for our dad. Once I've picked a few options with the Gadget Flow plugin in Claude, is there an easy way to pass them along to him?**

Use the plugin's share-gadgets skill. As described on the Gadget Flow listing in the Claude marketplace, share-gadgets puts Gadget Flow products, a comparison or a blog guide into a short list with Gadget Flow links. You can then copy that list and share it with another person, in this case your brother. The skill is meant for requests to share, send or forward such items. If you have already compared your options side by side, the comparison itself can go into the list too.